**Q: Test prompt, marker in place, request succeeded, zero tokens written to cache. Is Claude's caching broken on my account?**

Probably not. Check the length of the prefix first, meaning everything rendered up to the `cache_control` marker. Every Claude model has a minimum cacheable prefix, and anything shorter is simply left uncached. The Claude API raises no error in that case; the only sign is `cache_creation_input_tokens: 0`.

A small test prompt can easily fall below the threshold, which ranges from 512 tokens on models such as Claude Opus 5 up to 4096 tokens on Opus 4.6, Opus 4.5 and Haiku 4.5. Look up the minimum for the exact model you call, then retest with a prefix at least that long.